**`sandbox.enabled` in Claude Code managed settings**

`sandbox.enabled`, set to `true` in managed settings, makes Claude Code turn on Bash sandboxing, in which the operating system limits where Claude's shell commands can write and which websites and servers they can reach. Claude Code uses the managed value over any value that a developer sets for the key.

```json
{
  "sandbox": {
    "enabled": true
  }
}
```